Priya, an operations analyst at a Claude Enterprise organization, tries to upload revised plugin files with cURL. She wrote `-F 'files=@SKILL.md'`, and her upload does not go through as she expected.

The cause is the part name. Create Plugin Version, the Plugins API endpoint `POST /v1/organizations/plugins/{plugin_id}/versions`, takes a `multipart/form-data` body in which every file part must be named `files[]`. A part named plain `files` is not read. The corrected flag has brackets:

```bash
-F 'files[]=@/path/to/file'
```

She can send one part per file, with the part's filename set to the file's path inside the Plugin:

```bash
-F 'files[]=@SKILL.md;filename=skills/review-pr/SKILL.md'
```

A single `.zip` or `.plugin` archive holding all the files works too. Either way, the upload must include the manifest, `.claude-plugin/plugin.json`, whose `name` must equal the Plugin's `name`.